**I assumed the worksheets from Anthropic's lesson plan skill put a light, rounded box around each answer area so kids know where to write. Is that how it works?**

No. The `k12-lesson-plan-creation` skill in Anthropic's k12-teacher-skills repository defines an answer space on its printable Design pages as white space under the prompt with nothing drawn around it. Its guide `claude-artifact.md` rules out a border "however faint", rounded corners and any fill. What does vary is the amount of room, which is set by grade. A 2nd grader's answer needs close to three inches, while a 10th grader's needs at least an inch and a half.